**Q: My remote MCP server keeps failing to connect in Claude Code with a 401. The header is `Bearer ${ANTHROPIC_AUTH_TOKEN}` and I've triple-checked that the variable is exported. Is my token bad?**

The token never leaves your machine through that header. `ANTHROPIC_AUTH_TOKEN` is one of Claude Code's own credentials, and in a remote server's `url` and `headers` Claude Code reads such variables as empty, even when they are set. With this entry:

```json
"headers": {
  "Authorization": "Bearer ${ANTHROPIC_AUTH_TOKEN}"
}
```

the server receives `Bearer ` followed by nothing. It rejects the request, usually with a `401`, and Claude Code reports a failed connection. If the server really should get that token, copy it into a variable you name yourself and reference that one.